A shared-services lead for a logistics group wants rules for when slow-moving differences should climb the chain, and for when a worsening pattern should prompt a look at how the work is done. The reconciliation skill in Anthropic's finance plugin gives example triggers based on time. An item older than 60 days gets supervisor follow-up. An item older than 90 days gets controller or management review. A growing trend over 3 or more consecutive periods triggers a process improvement investigation. These thresholds are illustrative, and the skill says each organization should set its own according to its materiality level and risk appetite, so the lead may shorten or lengthen them. Reconciliations prepared with the skill should be reviewed by qualified financial professionals before sign-off, since it offers no financial advice.